Add Federation Rule Workspace (`POST /v1/organizations/federation_rules/{federation_rule_id}/workspaces`) enables a workload identity federation rule for a workspace through the Claude API, and what it can manage depends on the rule's `oauth_scope`. With an OAuth token, a caller can manage rules whose `oauth_scope` is `workspace:developer` or `workspace:inference`. For rules with any other scope, a Console session may be needed.